**Q: I'm pretty new to the Zoom Meeting SDK on Windows. My app sits in a meeting, and I'd like it to find out the moment somebody begins or ends a screen share. Is there something I can hook into?**

Yes. Write a share controller event listener, which is a class derived from `ZOOMSDK::IMeetingShareCtrlEvent`, and include the header `meeting_service_components/meeting_sharing_interface.h`. The example in the partner-built Zoom plugin, in Anthropic's knowledge-work-plugins repository, names its listener `MeetingShareCtrlEventListener`. Starts and stops arrive through the `onSharingStatus` callback. This excerpt leaves out the class's other members:

```cpp
#include <meeting_service_components/meeting_sharing_interface.h>

class MeetingShareCtrlEventListener : public ZOOMSDK::IMeetingShareCtrlEvent {
public:
    virtual void onSharingStatus(
        ZOOMSDK::SharingStatus status,
        unsigned int userId
    ) override;
};
```

The example registers its listener on the `IMeetingShareController` with `SetEvent`.